Credentials or MCP servers supplied on a single call of an Anthropic Python SDK message thread (beta) are absent when a tool runner later sends tool results, since those requests omit an earlier call's arguments. If a tool runner or a manual resume is in your plans, configure both on the thread or runner instead of per call. MCP servers should be set on the thread, and request options repeated at each invocation, when the runner is `thread.tool_runner()`.